The mark for Enterprise Frontier Safeguards (EFS) is how a platform serving Claude identifies an end customer as eligible, and Anthropic accepts it in place of its own verification. A platform can apply the mark without Anthropic's eligibility list when two conditions are both true. The customer must meet the platform's eligibility criteria, which Anthropic approved in writing, and the customer must have a direct agreement with the platform.